**`tool_result` blocks and user text in one message**

`tool_result` blocks come before any text in a `user` message on the Claude API, and among themselves they can be in any order. This holds for late results, the delayed outputs of async tool calls: a ready result precedes the user's text. If the user writes after Claude ended its turn and no result is ready, the user's message is sent as usual and the call stays running. On Claude Haiku 5.5, a ready result goes in a request of its own in that situation.